**Q: WebFetch and WebSearch aren't available in our Claude Desktop on 3P setup. Can we get rid of built-in things like deep-research?**

Yes, with the `disableBundledSkills` key. In Claude Desktop on 3P (third-party mode), this boolean disables Claude Code's bundled skills and workflows, deep-research and similar ones included. It is meant for your situation: use it where WebFetch/WebSearch aren't available. The key has existed since version 1.15962.0.

Don't confuse it with `skillCreationEnabled`. That key controls whether users can create and upload their own skills and whether Claude can save skills, and it has no effect on bundled skills. `disableBundledSkills` is the key that turns bundled skills off.